# The virtual pet that used to sit in Claude Code

A design student named Tomasz finds an old screenshot from a classmate. It shows a little creature perched next to the box where you type messages to Claude Code. He wants one in his own terminal and spends a while hunting for a way to switch it on.

The creature came from the Claude Code command `/buddy`, which has been removed. Through January 3, 2027 UTC, running `/buddy` hatched a virtual pet that sat beside the message box. A screenshot like his classmate's shows what the command did during that period, and Tomasz can't use `/buddy` to hatch a pet now.

To see which commands are available to him in his session, he can type `/` at the start of a message, or type `/` followed by letters to filter the list.